To add a `$` noun or withhold one, a mod for Claude Code has to name its hook target explicitly: `engine.create`. Broader ways of matching it, whether by `*`, by namespace or by negation, were reduced to observing in release 2.1.323. Only one written form of that hook is accepted by the validator, which fails a mod using any other. Mods that are already installed still load. The validator is the command `claude plugin validate`.